Google Cloud identity tokens are Google-signed tokens that a workload requests from the instance metadata server for its attached service account. Any Google Cloud compute environment with access to that metadata server can obtain one: Cloud Run, Cloud Functions, App Engine, Compute Engine (GCE), and Google Kubernetes Engine (GKE) with Workload Identity. Through Anthropic's Workload Identity Federation (WIF), the workload trades this token for a short-lived access token that authorizes calls to the Claude API.